**An org that used to return 200 from the Compliance API's Security posture endpoint has given us 404 for several days straight. Who do I ask?**

A 404 on several runs in a row, after an earlier 200, needs a person, once. Start with someone who has access to the Security posture page and ask whether the page was turned off for that organization. If it was not, contact your Anthropic representative. The organization might have been deleted, or your access, Security posture, or the endpoint might have ended for it. This differs from an organization that the endpoint does not serve, which returns a 404 on every run.